**Three sector overlays compared: fintech, health and government**

Anthropic's claude-for-legal repository includes a product-legal plugin whose launch-review skill describes its default 8-category framework as enterprise-SaaS-shaped. To compensate, the skill defines overlays, meaning lists of sector regimes for Claude to surface before calibrating severity. There are eight: children/minors, gaming/loot boxes/in-game currency, financial/fintech, health, education, employment/HR tech, government/public sector and consumer/retail/marketing. The overlay question accompanies the base-framework question in each affected category, since the skill warns that a launch can check all 8 boxes, miss a sector regime and still ship with a hole.

The table sets three of the overlays side by side.

| | Financial / fintech | Health | Government / public sector |
|---|---|---|---|
| **Listed without a stated condition** | GLBA (NPI, Safeguards Rule, Reg P); CFPB UDAAP; bank-partner sponsorship requirements and "true lender" exposure | FDA SaMD / clinical decision support / general wellness exemption | FedRAMP (Low / Moderate / High); FAR / DFARS |
| **State level** | State money transmission licensing (MTLs across about 50 states plus DC); state UDAP | State health-privacy laws: WA MHMDA, NV SB 370, CT HIPAA-analog | State-level equivalents such as StateRAMP; state procurement rules |
| **Listed with a condition** | Reg E / Reg Z where applicable; FINRA if brokerage | HIPAA if CE or BA; FTC Health Breach Notification Rule for non-HIPAA entities | CMMC where applicable; CJIS for law-enforcement data; IRS Publication 1075 for tax data |

The conditions differ in kind. The health overlay's conditions turn on the entity's status relative to HIPAA, the government overlay ties CJIS and IRS Publication 1075 to the type of data, and the fintech overlay ties FINRA to brokerage.